Serval is described in its Claude Marketplace listing as an AI-native service management platform, and the listing marks it as powered by Claude. Its stated job is to resolve employee requests automatically, using AI agents built for IT and enterprise service teams. The product appears on Claude Marketplace under the heading "AI-Native Service Management | Powered by Claude," and the descriptions there come from Serval as the provider.